If an error about an AWS KMS key policy appears only once the key meets a workspace, Claude Platform on AWS is behaving as designed. Registration comes with no separate validation step. The test is an encrypt/decrypt round that runs during the attach call, whichever route is used: the Claude Console, or the external key endpoints authorized through IAM actions. This is how the platform validates customer-managed encryption keys (CMEK).